Following a power cut, the server behind a ferry operator's delay-announcement writer boots again, but the folder that held its Idira token is gone and calls to Claude stop. The developer had made the folder by hand.

On VMs and bare metal, Idira Secure Workload Access (SWA) with Claude's Workload Identity Federation uses spiffe-helper to write the JWT-SVID, SWA's short-lived identity token, into `cert_dir`. Making `cert_dir` a tmpfs directory keeps the token off disk, but rebooting empties tmpfs. The service therefore has to create `cert_dir` on every start.

Run `spiffe-helper -config helper.conf` as a system service under the workload's own user. For `cert_dir = "/run/swa-agent/anthropic"`, set these in systemd:

```text
RuntimeDirectory=swa-agent/anthropic
RuntimeDirectoryMode=0700
```

Only the workload should be able to read the token file, because any process that reads it can call the Claude API as the workload.